A developer who wants to run a single test file in the Claude Agent SDK for Python passes that file's path on the command line, for example `python -m pytest tests/test_client.py`. When the whole suite is wanted, the argument is the directory instead: `python -m pytest tests/`. These two invocations are the testing commands given in the workflow notes of CLAUDE.md in anthropics/claude-agent-sdk-python.